The trace export at a retail company still carries the label "test" although it has served production for months. Tomasz, the operations lead, wants a copy-and-paste command in the runbook that fixes it. The company uses Claude on Google Cloud (Anthropic managed).

The beta Claude API operation Update a Telemetry Destination edits such a record: an OTLP/HTTP endpoint that receives OpenTelemetry spans. On Google Cloud (Anthropic managed), the curl pattern is:

```bash
curl https://claude.googleapis.com/v1/projects/$ANTHROPIC_GOOGLE_CLOUD_PROJECT/locations/global/claudeOrganization/invoke/v1/organizations/telemetry_destinations/$DESTINATION_ID \
    -H 'Content-Type: application/json' \
    -H 'anthropic-version: 2026-10-21' \
    -H "Authorization: Bearer $(gcloud auth application-default print-access-token)" \
    -d '{}'
```

An update must send at least one field, so Tomasz fills in the empty body with `{"display_name": "Production traces"}`. The fields he omits keep their stored values. If another request changes the destination at the same time, the API returns a 409 `conflict_error`, and he reads the destination again before retrying.